**`Box` props that the VS Code extension ignores**

`Box` is an element that a Claude Code mod (a plugin with a hooks module) can return in the tree from its `ui.render` hook. The Claude Code VS Code extension ignores these `Box` props:

- `position`, together with its `top`, `left`, `right`, and `bottom`
- `alignSelf`
- `borderDimColor`
- `hover`

For an ignored prop, the extension still draws the element, exactly as if you had left that prop out. Other elements, including `Text` and `Button`, have ignored props of their own.